`instructions` lets a single Claude Managed Agents session add its own guidance about an attached memory store (public beta, text documents that persist across sessions). The field sits on the `memory_store` resource, is optional, and holds up to 4,096 characters. It adds to the store's `name` and `description` without replacing them. A typical value asks the agent to consult the store first, as in this Python resource entry:

```python
{
    "type": "memory_store",
    "memory_store_id": store.id,
    "instructions": "User preferences and project context. Check before starting any task.",
}
```